A private registry can serve the Claude Enterprise MCP tunnel stack (the software you deploy on Helm or Docker Compose to run an MCP tunnel) in place of the public addresses. Setting this up takes three steps in a fixed order. First, verify the release at the public addresses. Second, copy it by digest with a tool that keeps the digest, such as `crane copy`. Third, point your deployment at the copies. The copying recurs: bring the new images into your registry before each upgrade.